The recording indicator in `RecordingControls`, a React example for the Zoom Video SDK for Web from the partner-built Zoom plugin (anthropics/knowledge-work-plugins), appears whenever the status is `RecordingStatus.Recording` or `RecordingStatus.Paused`. Its label is "Recording" or "Recording Paused", and it does not depend on whether the user is host. The plugin's recording guide advises showing such an indicator so that participants know they are being recorded.

```typescript
{(isRecording || isPaused) && (
  <div className={`recording-indicator ${isPaused ? 'paused' : ''}`}>
    <span className="recording-dot" />
    {isPaused ? 'Recording Paused' : 'Recording'}
  </div>
)}
```